**Calculating a task's time to live for Claude Code**

Add two durations: the longest time a job can run on the Model Context Protocol (MCP) server, and the time the server holds the finished result. Both count because the measurement begins at the task's creation. Thirty minutes of work plus an hour of retention comes to `5400000` milliseconds. That sum belongs in `ttlMs`, the field through which a server using MCP tasks tells Claude Code how long it keeps a task. When tasks never expire on the server, no sum is needed and the field is `null`:

```json
{ "ttlMs": null }
```